A progress display for a Claude Managed Agents (beta) dynamic workflow run shouldn't assume a fixed sequence of steps. Current behavior is sequential, in declared order, with no phase repeated, yet none of that is guaranteed by the API. Build for overlapping open phases and for a phase starting that was never listed. Expect too that a run may end as `completed` with some listed phases never started and no events sent about them. The workflow's declared list, which may contain nothing, is the `phases` field of `workflow_run.created`.